**Where can a Claude Code mod pin a tiny status that's always visible?**

I'd like a few characters near the prompt, in the corner of my terminal. What do I target, and what does it need?

**Answer:** Use the `BesidePrompt` render site by filtering your `ui.render` hook on `{ component: 'BesidePrompt' }`. It keeps a short status in view beside the prompt, at the bottom right of the terminal. Keep the text within `e.props.maxColumns` columns.

Two requirements apply. You need Claude Code v2.1.331 or later, and in the terminal you also need fullscreen rendering. Turn that on by running this at the Claude Code prompt:

```text
/tui fullscreen
```